**Rolling out file transfer, then testing it with a fresh session**

To test file transfer in Kubernetes sandboxes, start a new session, because any session whose sandbox already exists is left without copying. The rollout that precedes the test in self-hosted Claude Managed Agents (Files API in preview) is a Helm upgrade, run once per environment with its own release name, namespace, values files, and `--set` options, if any. For a release and namespace both called `cma`, the command is:

```bash
helm upgrade cma kubernetes/chart --namespace cma -f cma-values.yaml --wait
```